Some clients of a museum audio-guide writer will have their retained prompts and responses kept in the vendor's own bucket, and others won't. The developer remembers that a workspace divides those two kinds of traffic and starts looking for a new workspace to create, although the product calls Claude through Google Cloud.

The dividing line for Enterprise Frontier Safeguards (EFS), which is in beta (Preview on Google Cloud), depends on where Claude is served. On Claude Platform, a workspace separates EFS traffic from other traffic. On Claude Models on Google Cloud (Google managed), the platform's Google Cloud project separates them instead.

The vendor therefore dedicates one project to museums with EFS. Its own traffic and museums without EFS go through other projects, since the EFS project refuses requests without an active user profile on the models that EFS covers.